A university IT lead pushed a new gateway address to staff machines from a central server, and some lecturers saw an approval request before the change took effect. He asked whether another delivery method avoids that step.

For Claude Desktop on 3P with Microsoft Foundry as the third-party provider, the gateway address lives in `inferenceFoundryBaseUrl`. It can be set in three places: an MDM profile, the local configuration file, or a bootstrap server, which delivers configuration to the app. When a bootstrap server delivers it, it is one of the keys that require user consent. The value then applies only after the user approves it, unless machine-scoped device management set that server's address, and `trustBootstrapDelivery` overrides that default. A value in an MDM profile or the local configuration file needs no approval.